**`EnvironmentWorker` as a container's entrypoint**

`EnvironmentWorker` is the SDK class that can run a session inside a self-hosted sandbox for Claude Managed Agents (beta). Use it in place of the `ant beta:worker run` entrypoint when the sandbox serves custom tools or uses non-default memory sync settings. Construct the worker, then call `handle_item()` (TypeScript: `handleItem()`; Go: `HandleItem()`). That method picks up the `ANTHROPIC_*` variables that a spawn script, the host script that launches each sandbox, already forwards. Authentication comes from the work item's secret, a per-session credential issued by Anthropic, so the client is created without a credential. In Python:

```python
async with AsyncAnthropic() as client:
    worker = EnvironmentWorker(client, workdir="/workspace")
    task = asyncio.create_task(worker.handle_item())
```